# Questions about identifying Inference hooks requests

These answers concern the AI security server used by Inference hooks, a Claude Enterprise-only feature in which Anthropic posts a JSON body, called a frame, and the server returns an allow or deny verdict.

**Which headers are always there?**
Each request has `Content-Type` set to `application/json`, `User-Agent` set to `anthropic-dlp/1`, and `Accept-Encoding` set to `identity`.

**Which headers depend on setup?**
Custom request headers appear if an administrator configured them. The `webhook-*` signature headers appear once the organization has a signing secret.

**Does a server that answers `{"action": "allow"}` to every `POST` check any of this?**
No. Such a server treats an unsigned request the same as a signed one. It is enough for a first connection test, and signature verification should be in place before enforcement begins.

**How do I match a header log entry to a body log entry?**
Use `request_id` from the body, which equals the `webhook-id` header. It is an opaque identifier for a single frame, meant for correlation.

**Can I group frames by conversation?**
The `session_id` field is the conversation identifier when one exists, and it can be null. Compare it as a whole value and don't extract meaning from its contents. For Claude Code, keep in mind that the value is asserted by the client and is best-effort.

**How do I tell which Claude product a prompt came from?**
Read the `source` object of the prompt frame. In `{"application": "claude-ai", "client": "web"}`, the first key gives the Claude product and the second gives the kind of app.